**One of my agent's tools calls Claude internally to condense search results. Last week that tool handed back an empty string with no exception. The orchestrator has fallback, so how did this slip through?**

Check whether that inner call returned `stop_reason` set to `refusal`. A refusal, the response you get when a safety classifier declines a request, has HTTP status 200 and can have empty `content`, so error handlers don't catch it.

The orchestrator's fallback doesn't settle the matter. A model call made inside a tool is its own request path, and so is each subagent. Every one of them needs its own fallback, meaning its own way to send a refused request to another model.

List each place where your agent's code calls the Claude API, tools and subagents included. In each, check `stop_reason` before reading content, discard partial output on a refusal, and set up fallback.